Programmatic tool calling on the Claude API depends on a minimum version of the code execution tool, and that same version introduced persistent REPL state. To get both, the tool definition names it in the `type` field, and no beta header goes with the request:

```
type: "code_execution_20260120"
```

This version, `code_execution_20260120`, works with Claude Sonnet 4.5 and newer, Claude Opus 4.5 and newer, Claude Fable 5, and Claude Mythos 5.